Nadia, a technical writer, organized her company's style skill like a wiki. The main file points to an overview, the overview points to an index, and the index points to the page that holds the actual rule about product names. An agent has to follow three hops to reach it. The Agent Skills format advises against this shape: file references should stay one level deep from `SKILL.md`, the skill's required instruction file, and deeply nested reference chains should be avoided. Nadia flattens the structure by linking each needed file directly from `SKILL.md`, using a relative path from the skill root:

```markdown
See [the reference guide](references/REFERENCE.md) for details.
```

After the change, the product-name rule is in a file that `SKILL.md` itself names.